**Troubleshooting a Concept: "MCP Is Just Tool Use"**

**Symptom.** A developer treats Model Context Protocol (MCP) and tool use as two names for one thing, or assumes that a Claude application has to pick one of them.

**Cause.** This is a common misconception. Both ideas involve tools, but they answer different questions, and they are complementary.

**Diagnosis.** Start with what a tool is. A tool such as `get_repos`, in an app that works with GitHub, consists of a schema and a function. Two separate questions follow:

- *Where do the schema and the function come from?* MCP servers address this by providing them already defined. With a GitHub MCP server, both parts of `get_repos` sit in that server and not in the developer's own server.
- *How does Claude actually call the tool?* That is the subject of tool use.

**Fix.** Describe each concept by its job. MCP is a communication layer that brings Claude context and tools while sparing the developer a lot of tedious integration code. Tool use concerns Claude's calling of those tools.

**Check.** Ask who implemented the tools. If the developer wrote each schema and function in the application's own server, the developer did the work and maintains the integration. When the application connects to an MCP server, someone else has already done the implementation, and that server handles the connection to the external service.